A podcast-production agent works in an online audio editor. Sliding a clip along the timeline is a straight move, but drawing a volume curve means keeping the button down through several points.

The browser use tool (`browser_toolset_20260801`) lets Claude handle both in a browser that the application runs. For the straight move, one `left_click_drag` call presses at the `from` coordinate, drags to the `target` coordinate, and releases.

For the curve, Claude builds a custom drag. `left_mouse_down` presses and holds the left button at a coordinate, `mouse_move` moves the pointer to each further coordinate, and `left_mouse_up` releases the button at the final one.

All of these members accept coordinates only, not element references. The API doesn't check the values, so the application should validate them against its viewport. This toolset isn't currently available in Claude Managed Agents.